**Session tools update in a multiagent session: timing and scope**

A session tools update, made while a Claude Managed Agents (beta) session is idle, can change the `allowed_domains` or `blocked_domains` of `web_search` and `web_fetch`. In a multiagent session the timing is per thread: each one applies the new lists starting with its next turn. The scope has a limit. Agents in the `predefined_agents` list of `subagents` keep their own lists untouched, exactly as their definitions set them when the session was created, and those lists continue to be enforced alongside the new ones.